The review-contract skill in Anthropic's Legal Productivity Plugin covers at minimum 12 clause categories. They are limitation of liability, indemnification, IP ownership, data protection, confidentiality, representations and warranties, term and termination, governing law and dispute resolution, insurance, assignment, force majeure, and payment terms. For each clause, Claude assesses it against the organization's playbook, or against generic standards, and notes whether it is present, absent or unusual.